`ssh.log`, in Claude Desktop's logs directory, shows which client made an SSH remote session connection from a Windows device. The text `master ready for` marks the OpenSSH client, and `[SSH2Connection] Connected to` marks the built-in client. When one connection has both, the later entry counts. Searching for `this connection attempt uses` reveals the reason; for a host already in use, for example, the line ends with `host_kept`.